Customers of a moving company must accept a quote before a truck can be reserved. The assistant, on Claude Fable 5.2, includes the tool search tool because it has many tools, and the reservation tool sits in `tools` from the start with `defer_loading: true`. The developer treats that flag as a lock.

It is not a lock. Tool search can find and call a deferred tool, so with search in a Claude API request the reservation tool is reachable before any quote is accepted.

Keep it out of `tools` until acceptance. On that turn, append it with `defer_loading: true` and announce it with a `tool_addition` block in an appended `role: "system"` message following a user message (beta `mid-conversation-tool-changes-2026-07-01`). This respects preserved thinking, the check binding `thinking` blocks to the unchanged earlier conversation, because an unreferenced deferred tool lies outside the compared prefix.